Reporting a problem with Terraform-managed Anthropic resources starts with the request ID, which belongs in the report. After an API error, the beta Anthropic Terraform provider shows that ID along with the endpoint, the error type, and the error message. The report itself is filed as an issue in the GitHub repository `anthropics/terraform-provider-anthropic`.